An iPhone or iPad running a version earlier than iOS 26 doesn't meet the current requirement for Reflect, which is Claude's monthly recap of your usage (Free, Pro, Max and Ultra plans, memory on). That minimum applies for now. Whether on iOS or Android, bring the Claude app up to its latest version if Reflect is absent. Web and Claude Desktop users with the updated Settings layout should look in **Settings > Wellbeing** to find the recap.